**Q: Our team was thinking of committing one shared plugin settings file so everyone has the same config. That's how these `.local.md` files are meant to be used, isn't it?**

No. The plugin-settings skill in the plugin-dev plugin (anthropics/claude-plugins-official) sets three expectations for a Claude Code plugin's settings file, the `.claude/plugin-name.local.md` file that stores per-project configuration and state. The file should be readable by the user only, set with `chmod 600`. It should not be committed to git. It should not be shared between users. A committed, team-wide file would break the second and third of these. The skill describes the files as user-managed, and it says always to list `.claude/*.local.md` in `.gitignore`.